Large-scale document review, the examination of a high volume of legal documents, can be time-consuming and expensive when people do it manually. Claude can process and summarize vast amounts of legal material rapidly, which significantly reduces both the time and the cost involved. A need to do this review efficiently and affordably is a key indicator that an LLM (large language model) such as Claude fits the job. The benefit is particularly valuable in due diligence, contract analysis, and litigation discovery.